The Bitsight MCP server gives Claude users a way to search the Bitsight Knowledge Base for product guidance. The search happens without leaving the conversation. It is one of the key capabilities described for the Bitsight plugin in the Claude marketplace, alongside discovering the Bitsight API, reading Bitsight data, and making changes with the user's approval.